An IP counsel at a software company has answered the last setup question and wants to check that he was understood, then try something real. The cold-start-interview skill in the ip-legal plugin, from Anthropic's anthropics/claude-for-legal repository, closes with a summary and next steps. Claude is told to say what it heard, confirm that the practice profile at `~/.claude/plugins/config/claude-for-legal/ip-legal/CLAUDE.md` is written, and ask "What did I get wrong?" That question gives him the chance to correct the profile. Claude then offers a test: "Want to throw a proposed mark at clearance, or see what's coming up on the portfolio register?" One more offer depends on his setup. If an IP management system is connected, Claude offers to bulk-load the portfolio register and surface upcoming renewals.